A product manager notices that one app-building platform is ready on the very day Anthropic releases a new model, and she wants to know how a team can move that fast. Anthropic's Problem Solvers page explains the arrangement for Replit, the platform where people build ideas in natural language.

Replit chose Claude in early 2024 for its coding capabilities, and that decision evolved into a partnership. The page describes three steps. First, Anthropic brings Replit in on early research previews. Second, Replit builds against what is coming. Third, when a new model ships, Replit ships the same day. The early previews let Replit begin its work before the release date. The page describes this as Replit's arrangement with Anthropic.